A Claude Skill, a packaged process that Claude can activate in any conversation, can contain iteration and quality-standard questions as built-in steps. With such a design Skill, Claude evaluates its work against quality standards and benchmarks, and refinement happens inside the Skill's process instead of across several rounds of prompting. The technique is used to make Claude reject generic choices and opt for more creative, unique design decisions.